`/claude-api managed-agents-onboard` is a command typed inside Claude Code. It gives a guided setup for Claude Managed Agents, the hosted agent harness where a developer defines an agent's model, prompt and tools and Anthropic runs the loop, the tool execution and a sandboxed Linux container server-side.

```
/claude-api managed-agents-onboard
```